**Signed blocks with no reasoning text**

A Claude API response may contain a `thinking` block that has a signature but nothing to read. When the request never said how Claude's reasoning should be shown, the likely explanation is that the chosen model's own setting applied, and for many models that setting is `"omitted"`. Since the setting varies from one Claude model to another, code that needs readable reasoning should ask for `"summarized"` explicitly. The option involved is `display` in the `thinking` field, and its default is set per model.